Task 4 (Chart Generation) of the initiating-coverage skill, part of the equity-research plugin in Anthropic's `anthropics/financial-services` repository, includes a visual-quality checklist for the charts it produces. The checklist has five items. Resolution must be at least 300 DPI. The color scheme must look professional and stay consistent across all charts. Text must be clear and legible, with no font smaller than 9pt. Each chart must keep a proper aspect ratio with no distortion. Finally, no chart may show pixelation or artifacts.